Switching to a new request hook (the executable that blocks or answers requests) takes a restart of the self-hosted Agent Proxy in Claude Code, which looks for the hook once, at start. Keep the downtime shorter than a runner's lease, because a longer outage can make the runner exit and interrupt its sessions. On Kubernetes, the restart means rolling out the updated pod spec and waiting until the rollout finishes. Before restarting, change the pod's mount to the new ConfigMap, or set `SELF_HOSTED_AGENT_PROXY_HOOKS_DIR` to the new hooks folder.